Travelers who want to find a holiday home, a holiday apartment or a vacation destination somewhere in Europe have a plugin in the Claude marketplace built for that search. Its name is Novasol, and its marketplace entry describes NOVASOL as helping people discover these kinds of homes, apartments and destinations across the continent.